Seven JSON fields redeem a Linked billing authorization code (Claude Platform OAuth, beta), and they must be sent before the code expires 5 minutes after approval. The `redirect_uri` repeats the one in your pushed authorization request, and `code_verifier` is the PKCE secret you stored. In Python, read the assertion from the file named in `CLIENT_ASSERTION_FILE`, then post with `httpx2` and `timeout=10` to `https://auth.claude.com/v1/oauth/token`.

```python
body = {
    "grant_type": "authorization_code",
    "code": params["code"],
    "code_verifier": code_verifier,
    "redirect_uri": "https://app.example.com/claude/billing/callback",
    "client_id": "clid_01ABcDeFgHiJkLmNoPqRsTuV",
    "client_assertion_type": "urn:ietf:params:oauth:client-assertion-type:jwt-bearer",
    "client_assertion": Path(os.environ["CLIENT_ASSERTION_FILE"]).read_text().strip(),
}
response = httpx2.post("https://auth.claude.com/v1/oauth/token", json=body, timeout=10)
```